`confirm` sees member names, and member names say little about consequences. In the browser toolset, a beta class in Anthropic's Python and TypeScript SDKs, members are the actions Claude can call, and `confirm` is the callable that approves or refuses each call. Buying an item, sending a message and accepting terms all happen through everyday members such as `left_click` and `type`, so a name check cannot isolate them. To put those actions in front of a person, add the everyday members to the set your callable asks about:

```python
GATED = {"javascript_exec", "file_upload", "left_click", "type"}
```